**Q: We have NetSuite connected. Do I still have to list every supplier by hand when setting up Claude for Manufacturing?**

You don't. Step 8 of the `onboarding` skill tells Claude that where the ERP, either NetSuite or Infor M3, is live, it should read the vendor list from that system and ask only which vendors are approved for what. The step captures four things: the standards the plant is certified to, its standard supplier quality clauses, its standard commercial terms, and its approved supplier list by commodity. The `supplier-quote-request` skill builds its candidate list from that approved list. For any list that already exists, Claude is told to ask for the document rather than reconstruct it in conversation.